A spend limit increase request can be approved automatically under an organization's auto-approval setting, or resolved some other way, such as an API approve or deny call, an admin's action in claude.ai, or an action by Anthropic. Approving through the Claude API's beta Approve Spend Limit Increase Request endpoint belongs to the second group, so the response marks the request with the `decision` variant:

```json
"resolution": {"type": "decision"}
```